Procurement, supply chain and category management processes can span ERPs, supplier portals, spreadsheets, email and phone calls. One company runs them with AI agents, orchestrating the workflows through the Agent SDK, and each API call in those workflows runs under Anthropic's Zero Data Retention mode. That company is Duvo, which is built entirely on Claude and appears in Anthropic's Founder's Playbook.